**We have a New Relic account and MCP access is on. That means every tool in the Claude connector is available to us, correct?**

Not quite. The AI analysis tools of the New Relic connector for Claude have an extra requirement: New Relic's Advanced Compute add-on. That add-on is listed separately from the other prerequisites, which are a New Relic account, MCP access enabled in the organization's feature control manager, and a user role with MCP read permission. If your team plans to use the AI analysis tools, check that you have Advanced Compute before you connect Claude to New Relic.